**`display` as a top-level argument or nested?**

*Q: Python SDK. I was about to pass `display="summarized"` straight to `client.messages.stream()` alongside `model`. Correct spot?*

It belongs one level down. `display` is a key within the `thinking` parameter, sitting beside `type`. Setting it to `"summarized"` asks the Claude API for a summary of Claude's thinking. Anthropic's streaming example combines it with adaptive thinking on Claude Opus 5.6:

```python
with client.messages.stream(
    model="claude-opus-5-6",
    max_tokens=16000,
    thinking={"type": "adaptive", "display": "summarized"},
    messages=[{"role": "user", "content": prompt}],
) as stream:
    for event in stream:
        print(event.type)
```

Both keys travel in the same dictionary. The summary text then shows up in `thinking_delta` deltas whenever Claude thinks.